**Architecture decision record: reach external tools through the Managed Agents MCP connector**

*Context.* Our agents run on Claude Managed Agents and need to work with services outside the platform, starting with GitHub. Several teams will start sessions from the same agent, and each team has its own credentials.

*Decision.* We will use the MCP connector. It speaks the Model Context Protocol (MCP), a standardized protocol through which an agent reaches external tools, data sources and services. Each remote MCP server is identified by an endpoint URL.

*Rationale.* The connector divides configuration into two steps. Creating the agent records which servers it connects to, by name and URL. Creating a session supplies authentication by pointing to a vault, which is a collection of credentials registered in advance. The agent definition therefore contains no secrets, and two sessions of one agent can authenticate as different parties.

*Consequences.*

- The feature is in beta, under the beta header `managed-agents-2026-04-01`. That status applies on every platform that offers it: the Claude API, Amazon Bedrock, Claude Platform on AWS, and Claude Models on Google Cloud (Anthropic managed).
- A later move to Amazon Bedrock would change the setup. AgentCore Gateways take the place of server URLs there, and the default permission policy is different, so the Bedrock guide for Managed Agents has to be read first.
- Sessions are stateful resources. A session's transcript stays stored until someone deletes it.
- The connector is not eligible for zero data retention (ZDR). Self-hosted Managed Agents under Legacy ZDR is the single exception.

*Status.* Accepted for the Claude API deployment.